"Finish the payment form, then check it over for security problems," Kwame tells Claude Code at the start of a task. He would like the check to be part of the same request, without coming back to type a separate command once the coding is done.

Claude Code 2.1.108 (April 14, 2026) made this possible. From that release, the model in a Claude Code session could discover and invoke built-in slash commands, the commands that ship with Claude Code and start with `/`. The examples named were `/init`, `/review`, and `/security-review`. The route was the Skill tool, which the model called to run them.

For Kwame, this meant describing the whole job in plain words, including the security review, on version 2.1.108 or later. The model was then able to find `/security-review` and invoke it through the Skill tool.